A member of a Team or Enterprise organization may find that Claude Desktop won't install an `.mcpb` file, or won't install directory extensions that the organization hasn't listed. Both restrictions come from one setting, which stays off unless someone enables it or the organization's configuration does. Because file installs are ruled out, in-house extensions need to be uploaded for the organization. Filling the list first, ahead of enabling the setting, lets members keep what they depend on. That setting is the desktop extension allowlist.